**Questions and answers: the international side of Claude for Small Business**

*Does any integration name markets outside the United States?*
MYOB's partner statement does. It says MYOB in Claude for Small Business, Anthropic's set of connectors and workflows for owners, helps ensure that insights and actions are grounded in the financial and operational records businesses already rely on. The result, it says, is more relevant guidance for Australian and New Zealand businesses.

*What helps an owner pay suppliers abroad?*
According to the Airwallex statement, an owner can use simple prompts to convert currencies to pay global suppliers. The same statement lists accepting payments and managing cash flow.

*Is a website tool among the integrations?*
Wix said it is bringing both its website builder and its business platform into Claude for Small Business, so that users can build a site and manage the business directly where they are already working.

*Which entrepreneurship partnerships reach beyond one country?*
Anthropic announced two with the fall release. Globally, it is a founding partner of IncuVersity, a new program from The DO whose goal is helping 20,000 early-career entrepreneurs build businesses with Claude over the coming years. It is also partnering with Echoing Green, a backer of early-stage social entrepreneurs around the world, while that organization incorporates Claude into its new AI-focused programming.

*Why does Anthropic work with such organizations?*
Its explanation is a belief that small businesses adopting AI could bring significant public benefit through economic growth and employment. For that reason, Anthropic says, its Beneficial Deployments team works with organizations that support small business owners and entrepreneurs.